To add an MCP server while working in the Code tab of Claude Desktop, use the shared configuration files or, in a local or SSH session, the Connectors UI. To handle plugins there, open the Plugin manager UI. The same two jobs in the terminal-based Claude Code CLI are done with a `.mcp.json` file or the `claude mcp add` command for servers, and with the `/plugin` command for plugins.